**What should my validator check in the per-message part of a Safety Case response?**

That part is `verdicts`, an optional list in the response file that answers a Safety Case in Enterprise Frontier Safeguards (beta). It lets you judge messages separately, with one entry per judged message:

```json
"verdicts": [
  {
    "item_id": "msg_01XFDUDYJgAACzvnptvVoYEL",
    "determination": "violation",
    "policy_category": "cyber"
  }
]
```

Reject the file if `verdicts` is `null`, if the same `item_id` shows up twice, or if an `item_id` doesn't belong to that Safety Case. Accept a list that covers only some of the messages, and accept a file with no `verdicts` key at all. Each entry has an `item_id` and a `determination`. The `policy_category` is optional and accompanies `violation`.